**Q: Somebody else configured our Managed Agent. How do I compare its settings with Anthropic's security recommendations while leaving everything exactly as it is?**

In Claude Code, type:

```text
/claude-api managed-agents-secure
```

This checks the agent's settings against the guide titled "Secure your Managed Agents deployment". The check is read-only, so the settings are reviewed and nothing in them is changed. The subcommand belongs to the `claude-api` skill, which gives Claude reference material on the Claude API and on Claude Managed Agents (beta), Anthropic's hosted surface for server-managed stateful agents. Specifically, it is offered in the version of the skill that comes bundled with Claude Code.